From version 2.2.10 onward, the Zoom Video SDK for Web offers a VideoPlayer-based route for showing someone else's shared screen, and it is the recommended one over the legacy canvas method. When the `active-share-change` event signals `'Active'`, the app gets back a VideoPlayer element for the sharer's `userId` and places it in a container on the page. The method that produces the element is `attachShareView`.

```javascript
const element = await stream.attachShareView(userId);
document.getElementById('share-container').appendChild(element);
```